Once a request to `claude-sonnet-5-5` has asked for `<summary></summary>` tags and set `stop_sequences=["</summary>"]`, the closing tag is gone, but the opening tag and any text before it remain in the reply. Removing them takes two moves in Python: concatenate the response's text blocks, then keep only what follows the first `<summary>`.

```python
text_blocks = [block.text for block in response.content if block.type == "text"]
reply = "".join(text_blocks)
summary = reply.split("<summary>", 1)[-1].strip()
```

The Claude Cookbook guide "Summarization with Claude" puts the concatenation in a helper named `get_text` and writes the extraction as `get_text(response).split("<summary>", 1)[-1].strip()`.